**I read that Anthropic's Java SDK v3 adds `of(...)` shortcuts, so I expected one on `BetaManagedAgentsAlwaysAllowPolicy`. Why did it lose `of(type)` instead?**

The new factory method goes to classes that still have one required field. Java SDK v3, for Claude API version 2026-10-21, makes a required one-value `type` a constant that the builder fills in, and that leaves some classes with no required fields at all. Such a class loses `of(type)`. Its unions also lose the overload that took the enum, for example `ofAlwaysAllow(type)`.

Create this beta Managed Agents policy with a builder that sets nothing:

```java
BetaManagedAgentsAlwaysAllowPolicy.builder().build()
```

The same empty builder form applies to other classes left with no required field.